The judge in the commerce-evals skill (commerce-builder plugin, anthropics/commerce-agents) scores a case's `rubric`. There is one judge call per dimension, such as budget respected, no invented availability, or trade-off stated, and each returns structured output with a verdict and a reason. The transcript reaches the judge as quoted material, with tool results and component payloads included. When it exceeds the judge's window, it is truncated from the start so the graded turn survives, and the truncation is recorded on the outcome.